A card that works for one purchase only, plus a request for approval designed to come before every purchase: these two safeguards apply when the Claude Duet research preview buys something on your behalf. The payment runs through one of two wallets, Stripe's Link or Shopify's Shop Pay. Someone who looks for them in the connectors directory is in the wrong place, because they are set up within Claude Duet, which is currently the only place they are offered.